**Multiple messages and images from Python**

A Python program that needs to send a series of messages to one Claude Agent SDK session calls the same method for every message, and the argument depends on the content. Plain text travels as a string, as in `await client.query("Describe what a queue does.")`. An image requires an async generator yielding user message dicts, so with such a generator named `image_message`, the call is `await client.query(image_message())`. The `client` object in both calls is an open `ClaudeSDKClient`, imported from `claude_agent_sdk`.